A language-learning app's agent acts as though it has a folder of student notes, yet the notes never arrive in the sandbox. The developer had copied a Python worker configuration from a batch file-conversion service, including `memory_sync_interval=None`.

That value switches memory off. In Claude Managed Agents self-hosted sandboxes (beta), the SDK's `EnvironmentWorker` downloads and syncs memory stores, which are files held by Anthropic and attached to a session. Setting its sync interval to `None` in Python, `null` for `memorySyncIntervalMs` in TypeScript, or a negative duration for `MemorySyncInterval` in Go disables memory support entirely. Stores are neither downloaded nor synced. A session with stores attached runs without them, even though its system prompt still describes them.

Disabling belongs only on workers whose sessions never attach memory stores, such as the conversion service. The learning app should remove the setting to get the 15 s default, or choose 5 s or more.